**Deciding what to do with each review finding in Claude Code**

After Claude Code's `/code-review` reports on a change, each finding calls for its own decision. Is the problem real and important enough that it has to be corrected? That finding is "fix now". Does it look wrong, or are you unable to confirm it? A reviewer with no session history can overlook things too, so it goes under "ask why". Is it true but minor? Such items can often be grouped and handled together in a single later session, and their pile is called "leave it".